Standard data retention on Claude Platform keeps data for 30 days, and it is one of two workspace configurations that accept a customer-managed encryption key (CMEK). The other is a workspace that uses Enterprise Frontier Safeguards (EFS), which is in beta. A key can be attached only in these two cases. A workspace still on legacy zero data retention (Legacy ZDR) doesn't qualify, because CMEK encrypts stored data and Legacy ZDR stores no prompts or responses.